**Q: Does the Console link carry over when an Ultra subscriber upgrades to Team? I assumed the credits would simply change amount.**

The link doesn't carry over. Upgrading from Claude Max or Ultra to a Team plan ends the link between your Claude Console organization and the Max or Ultra plan, so the team's Claude API credits have to be claimed afresh.

A Team owner can make that claim once the Team plan has been active for 7 days. The person claiming needs the Primary Owner or Owner role on the Team plan and the Admin or Billing role in the Console organization. They link the organization on claude.ai under **Organization settings > Billing**, in the **API credits** section.